Reorganizing how customers map to profiles takes restraint if you provide Enterprise Frontier Safeguards (EFS) with Claude. Moving a customer to another profile on the 3rd of a month and again on the 20th would be two changes inside 30 days, which is one too many. The expected practice is no change at all, and where one is needed, at most one in any 30-day period. This is the rule on changing an end customer's user profile, where an end customer is a customer of yours.